**Changing only some fields of an external key config**

Changing part of an external key config in the Claude API does not require resending the whole config. Fields left out of the request keep their current values, because the update is partial. The request is a **POST** to `/v1/organizations/external_keys/{external_key_id}`, where `{external_key_id}` identifies the config being changed. The operation's name is Update External Key.